**Safety Case and Transcript storage** is where to look when an Enterprise Frontier Safeguards (beta) workspace save fails under three conditions together: you chose a bucket for that setting, the Claude Console lists no failed checks, and the error says nothing about Human Review. Treat it as Anthropic refusing the bucket under that setting. Inspect the names of the Amazon S3 bucket's IAM roles next. Fixed names, such as `anthropic-efs-ingest`, mark a bucket that can't receive Transcripts and Safety Cases, and saving again won't change the outcome.